**Q: EBITDA and margins in the 3-statement-model skill: which definitions, which denominator?**

Net Revenue is the denominator for every margin. The formula reference for the 3-statement-model skill, in the model-builder plugin of Anthropic's anthropics/financial-services repository, defines them this way:

```
Gross Margin %      = Gross Profit / Net Revenue
EBITDA              = EBIT + D&A  (or = Gross Profit - OpEx)
EBITDA Margin %     = EBITDA / Net Revenue
EBIT Margin %       = EBIT / Net Revenue
Net Income Margin % = Net Income / Net Revenue
```

EBITDA (earnings before interest, taxes, depreciation and amortization) has two permitted routes. One adds depreciation and amortization (D&A) back to EBIT, which is earnings before interest and taxes. The other subtracts operating expenses (OpEx) from Gross Profit. Net Revenue here means Gross Revenue minus returns, allowances and discounts.